Google Cloud Support (https://cloud.google.com/support) has a three-part role for people who use Claude Models on Google Cloud (Anthropic managed), the Anthropic-run Claude API reached through a Google Cloud project. It handles the Google Cloud account, it handles access, and it handles billing. This matches how the offering works, since Google Cloud is the party that handles access and billing for it. Topics about Claude itself, including models, API errors, and rate limits, go to Anthropic Support instead.